**Tough literature reviews do not settle the setting**

A materials science lab uses a Claude API agent to investigate open questions across many papers. Its developer reasons that questions this demanding obviously call for maximum thinking, and has never tried anything else.

Difficulty alone does not justify that choice. The control involved is effort (`output_config.effort`, on models that expose it), which sets thinking and tool-call depth. On one deep-research benchmark, published scores came out nearly level at `low`, `medium` and `high`, while cost per task climbed with the setting.

That result describes one benchmark. Whether extra effort buys accuracy for the lab is something only an effort sweep can show. In a sweep, the same sample requests run at each level on one model, byte-identical except for `output_config.effort`, each level in its own session. The sample should include a question the researchers know is hard, because curves are flattest on easy tasks.